A developer reading Anthropic's `anthropics/healthcare` repository notices that the clinical-trial-protocol skill has six separate instruction files. She asks why Claude does not load them all at the start and run several at once to finish sooner.

The skill forbids both. It uses lazy, on-demand loading, telling Claude to read a step's subskill file, the markdown instructions for that step, only when the step is about to execute and never in advance or "to prepare". For example, Claude reads `references/01-research-protocols.md` only when Step 1 needs to run. The stated reason is that pre-reading all subskills wastes context and memory. Steps must also run sequentially, not in parallel, and the protocol development Steps 2, 3 and 4 go in that order.